**Supplying a marketplace token from a script**

An access token for a private plugin marketplace can come from a program that prints it. Claude Desktop on 3P (third-party deployments) passes the printed token in an `Authorization: Bearer` header when the marketplace's `source` is `url`. For Git fetches it uses the token as the password with the username `x-access-token`, a form that works with GitHub, GitLab and Azure DevOps. The executable is named in the `credentialHelper` field of the `allowedPluginMarketplaces` entry.

```json
{
  "source": "url",
  "url": "https://plugins.example.com/marketplace.json",
  "credentialKind": "credentialHelper",
  "credentialHelper": "/opt/example/print-token"
}
```